# Troubleshooting: downloads and installs fail in Claude Science on your computer

These entries cover Claude Science code that runs in the virtual machine on your own computer through the Claude desktop app.

**Claude Science does nothing in this conversation.** Check whether the chat is Incognito. Claude Science doesn't work in Incognito chats.

**A Python, conda, CRAN, or Bioconductor package won't download.** Package downloads need **Use the internet while making files**, which some accounts call **Allow network egress**. Turn it on, or ask an Owner on a Team or Enterprise plan. R itself also downloads, the first time you use it.

**GO.db won't work.** Bioconductor data packages such as GO.db don't work on your own computer yet.

**Installs worked at the office and fail at home.** If a package mirror (your organization's own package source) is saved, installs in the virtual machine fail when that mirror is unreachable. Leaving the organization's VPN can cause this.

**Code can't reach a website that hosts your dataset.** Add the site in **Settings > Capabilities**. On Team and Enterprise plans, an Owner adds it in **Organization settings > Capabilities**. Adding sites requires Claude desktop app version 19.9903.1 or later, and you need to start a new chat after the site is added.

**The site is blocked even though Any website or All domains is selected.** In a chat, those two options let the virtual machine reach package sites only. List each site you need instead. The options act differently in a Cowork task, where they open other sites too.